**When Anthropic deletes something from our EFS bucket, is it gone instantly?**

*I always took "deleted" to mean the bytes disappear on the spot.*

It happens in stages. A customer-owned Amazon S3 bucket for Enterprise Frontier Safeguards (EFS, beta) keeps versions, so a delete by Anthropic's maintenance role does only one thing: it adds a delete marker. The old version of the object is still stored.

Permanent removal is the job of the bucket's lifecycle rules. They delete each old version at least 3 days later, and after that they remove the delete marker. Treat 3 days as a minimum, not an exact schedule, and expect to find both old versions and markers in the bucket during that gap.